**Decision guide: turn off propagation, or turn off Anthropic SDK spans entirely?**

Two OpenTelemetry options in the Anthropic SDK help when other instrumentation in your application overlaps with the SDK's own tracing. Both are on by default, and they switch off different things.

*Your HTTP client instrumentation already sends trace headers.* Turn off `propagation`. Propagation is the sending of trace context and baggage headers along with each request. With it disabled, for example through `ANTHROPIC_OPEN_TELEMETRY_PROPAGATION=false`, the SDK stops adding those headers and keeps emitting spans. Go exposes the option as `option.WithOpenTelemetryPropagation()` and Rust as `OpenTelemetry::propagation()`. C# is the one SDK that lacks it.

*Another library already traces the SDK.* Turn the spans off for that client. In Python:

```python
quiet_client = Anthropic(open_telemetry=False)
```

The environment form is `ANTHROPIC_OPEN_TELEMETRY=false`. TypeScript, Java and PHP call the option `openTelemetry`, C# calls it `OpenTelemetry`, Go uses `option.WithoutOpenTelemetry()`, and Rust uses `.open_telemetry(false)`.

*You want the spans, but in a particular place.* Neither switch is the right tool. Use `tracer_provider` to select which tracer provider, the object that creates spans and passes them to an exporter, receives the SDK's spans. Left unset, it is the provider your application registered.

*Code or environment?* The SDK's OpenTelemetry options govern what spans contain and where they go. Any of them can be set in code, and some also have a variable. Propagation, the off switch, content mode and the content limit each have an `ANTHROPIC_OPEN_TELEMETRY*` variable. `tracer_provider` and `conversation_id` have none and are set in code.